`predefined_agents`, the roster list under `subagents` in a Claude Managed Agents (beta) `multiagent` block, accepts a cheaper worker's ID beside `{"type": "self"}`. The worker is created first as a second agent on a smaller current-generation model, with a narrow `system` prompt and only the tools its job requires. In Python:

```python
worker = client.beta.agents.create(
    name="Web researcher",
    model="claude-haiku-5-5",
    system="Answer exactly the question you are given. Report concise findings with a source URL or file path for every claim.",
    tools=[{
        "type": "agent_toolset_20260401",
        "default_config": {"enabled": False, "permission_policy": {"type": "auto"}},
        "configs": [{"name": n, "enabled": True} for n in ("read", "glob", "grep", "web_fetch", "web_search")],
    }],
)

# In the coordinator's multiagent block:
subagents = {"type": "enabled", "predefined_agents": [worker.id, {"type": "self"}]}
```